A platform engineer at a logistics firm picked one agent design months ago and now worries that new requirements will force a complete rebuild. She asks whether choosing a single pattern locked her team in.

Anthropic's Building Effective AI Agents guide offers a decision framework that weighs control needs, problem complexity, resource limits and domain expertise to suggest a single agent, a workflow or a multi-agent system. The guide says this framework gives clear starting points. It adds that production systems often evolve into hybrid architectures, meaning designs that combine several patterns strategically.

For the engineer, the first choice was a starting point. According to the guide, understanding how patterns combine prevents architectural dead ends and enables systematic scaling, so her next step is to study the combinations and see which could extend her system.